**Q: My agent has a long cached conversation. Can I bump effort up for one tricky step without losing the prompt cache?**

You can with per-message effort, provided your platform supports it. Claude Fable 5.2, Claude Mythos 5.2 and Claude Opus 5.6 all allow the effort level, which controls how many tokens the model spends, to change in the middle of a conversation. The mechanism is a per-message `output_config`, and using it preserves the prompt cache. A conversation could therefore run at `medium`, switch to a higher level for the difficult part, and keep its cache. Confirm first that your platform is among those supporting per-message effort.